# Decision guide: where to look when building with the Zoom Meeting SDK for Web

The Zoom Meeting SDK Web skill (`zoom-meeting-sdk-web`) is one of the skills in the partner-built Zoom plugin for Claude in Anthropic's knowledge-work-plugins repository. It points developers to different places depending on what they need, and the descriptions below are the skill's.

**If you have not yet chosen between the two views,** open `zoom/meetingsdk-web-sample` on GitHub. It holds the official samples for Client View, the full-page option, and for Component View, the embeddable option.

**If your front end is React,** use `zoom/meetingsdk-react-sample`, a React integration written with TypeScript and Vite.

**When the app has no way to obtain a signature,** turn to `zoom/meetingsdk-auth-endpoint-sample`, a backend that generates the Meeting SDK signatures passed when joining a meeting.

**When a Vite app needs to know where that backend is,** put the address in `.env.local` as `VITE_AUTH_ENDPOINT`. The skill's template value is `http://YOUR_AUTH_SERVER_HOST:4000`, so port 4000. The SDK key goes in the same file as `VITE_SDK_KEY`, and the app reads both like this:

```tsx
const authEndpoint = import.meta.env.VITE_AUTH_ENDPOINT;
const sdkKey = import.meta.env.VITE_SDK_KEY;
```

**For the SDK source or `helper.html`,** the repository is `zoom/meetingsdk-web`.

**To look up an error code from the SDK,** stay inside the skill and read `troubleshooting/error-codes.md`. The skill's troubleshooting index describes that file as covering all SDK error codes and gives their range as 3000-10000. A neighbouring file, `troubleshooting/common-issues.md`, offers quick diagnostics and fixes.